Once the exported folder has been reviewed, two actions remain before a Create with Claude plugin from claude.ai or the Claude desktop app is submitted to Anthropic's directory. First you push the folder, and then you go through the regular plugin submission process. Because the directory reads plugins from GitHub, the push goes to a GitHub repository, and that repository has to be a public one.